**Q: How can I tell, before deploying, that a Claude Enterprise MCP tunnel Helm install will use the images I built for our forward proxy?**

Render the chart and look for your digests on the images. To get them there, set `repository` and `digest` for each image that you built, inside the `gateway` and `tunnel` keys that `values.yaml` already has:

```yaml
gateway:
  image:
    repository: <your tunnel-gateway repository>
    digest: <your tunnel-gateway digest>
tunnel:
  client:
    image:
      repository: <your tunnel-client repository>
      digest: <your tunnel-client digest>
```

`gateway.image` selects `tunnel-gateway` (the proxy), and `tunnel.client.image` selects `tunnel-client`. List a pull Secret under `imagePullSecrets`, and create that Secret before you deploy.